A physics graduate student named Tomás is signing in to Claude Code, Anthropic's terminal coding tool, for the first time. He has several browser tabs open and pastes a web address where the terminal wanted a code. He wonders whether he has to start the whole process over.

In Claude Code 2.1.326 he doesn't. That release changed sign-in prompts so that pasting a verification code or a web address brings up a message saying what to do instead, and the prompt stays open so he can paste the right code. The `/login` screen was improved in the same release: the code goes in a proper text field, and a rejected code says why directly under it. If his terminal window is short, pasting scrolls the field into view. Tomás reads the hint, copies the right code and pastes it into the same prompt.